**We're planning a code review setup, and a colleague says we don't have to pick between Skills and subagents because they can be combined. Is she right?**

She is. Anthropic's March 5, 2026 guide "Skills explained" suggests using the two together when you want subagents with specialized expertise, and its example is code review: a code-review subagent can use Skills for language-specific best practices. A subagent is a self-contained agent that handles a workflow independently, with its own context and tool permissions. Skills are folders of instructions, scripts and resources that any Claude instance can load. The combination pairs the independence of a subagent with the portable expertise of Skills, and subagents can access Skills in Claude Code and the Agent SDK.